**Q: Could someone show a complete Python example for the Claude Agent SDK that sends traces, metrics, and logs to an OpenTelemetry collector?**

Put the variables in a dictionary and pass it as `env` on `ClaudeAgentOptions`. Python merges it on top of the inherited environment. `CLAUDE_CODE_ENHANCED_TELEMETRY_BETA` is there for traces, which are in beta; metrics and log events don't need it. Substitute your own endpoint and token.

```python
import asyncio
from claude_agent_sdk import query, ClaudeAgentOptions

OTEL_ENV = {
    "CLAUDE_CODE_ENABLE_TELEMETRY": "1",
    "CLAUDE_CODE_ENHANCED_TELEMETRY_BETA": "1",
    "OTEL_TRACES_EXPORTER": "otlp",
    "OTEL_METRICS_EXPORTER": "otlp",
    "OTEL_LOGS_EXPORTER": "otlp",
    "OTEL_EXPORTER_OTLP_PROTOCOL": "http/protobuf",
    "OTEL_EXPORTER_OTLP_ENDPOINT": "https://collector.example.com:4318",
    "OTEL_EXPORTER_OTLP_HEADERS": "Authorization=Bearer your-token",
}


async def main():
    options = ClaudeAgentOptions(env=OTEL_ENV)
    async for message in query(
        prompt="List the files in this directory", options=options
    ):
        print(message)


asyncio.run(main())
```

The Claude Code CLI exports to the collector while the loop consumes the response stream.